**Q: I remember Sonnet 5's $2/$10 price being shown in Claude Code as a limited-time promo. Should I budget as if it's temporary?**

That label is outdated. Claude Code 2.1.243 (August 25, 2026) updated how Sonnet 5's pricing is displayed: $2/$10 per Mtok (million tokens) was shown as its standard list price rather than a limited-time promo. The update applied in two places. One was the `/model` picker, where you choose a model. The other was the `claude-api` skill that comes bundled with Claude Code. The figures shown were the same $2/$10 per Mtok, and what changed was the description of them, from promotional pricing to Sonnet 5's standard list price as of that release.